**Putting MCP webhook events back in order**

Webhook deliveries from an MCP server can land out of sequence: every event has its own retries, and concurrent requests can overtake one another. Poll and push do not have this problem inside one subscription, where events follow the server's production order. Between separate subscriptions, none of the three modes promises a sequence. For a client of the Events extension (SEP-3415, created 2026-10-05) that depends on order, the field to use is each event's `timestamp`.